Binder Gauntlet, Anthropic's skill for de novo miniprotein binder design, accepts two optional inputs. One is a counter-target: a close homologue that the binder should not bind, supplied in the same format as the target when selectivity matters, so that candidates are refolded against both. The other is a few sentences of prior knowledge in the prompt. These can state which surface matters biologically, which epitopes existing molecules cover, any length or composition limits from the expression system, and the intended format (bare binder, Fc fusion or tracer).